Timing decides where a system-level instruction goes in a Claude API request. An instruction that is known from the outset belongs in the top-level `system` parameter. One that turns up later can be appended to `messages`, provided that the model supports it and the spot is legal: never first in the array, directly after a user message (or after an `assistant` message ending in server-tool use), and either at the very end or with an `assistant` turn next. This second form is a mid-conversation system message, shown here in TypeScript:

```typescript
const response = await client.messages.create({
  model: MODEL_ID, // must support mid-conversation system messages
  max_tokens: 16000,
  system: "You are a helpful coding assistant.",
  messages: [
    { role: "user", content: "How do I read a JSON file?" },
    { role: "system", content: "Terse mode enabled - keep responses under 40 words." },
  ],
});
```